A bookkeeper who works for local shops wants one list of the people she deals with, and she wants to see at a glance how long it has been since she spoke with each of them.

In the lightweight CRM that Claude builds under the crm-autopilot skill of Anthropic's Small Business plugin, a spreadsheet-style record for owners with no CRM, that list is the Contacts tab. It has eight columns: Name, Company, Email, Phone, Role, First seen, Last contact and Notes. First seen holds a date. Last contact is auto-updated on every logged activity, so when an email, call or meeting with one of her shop owners is logged, that person's Last contact changes without her typing it.